"Can I get the standings image from the spring open again?" a chess club organizer writes in August. The tournament app had Claude draw that image in April, and the developer assumes it expired long ago.

It is still retrievable if nobody deleted it. The image came from the code execution tool, which lets Claude run commands in a sandboxed container. Container data is kept for up to 30 days, but a file that code execution creates in the Files API is outside that limit: it persists until you delete it. With the file's ID, the app downloads the contents from this endpoint:

```
GET /v1/files/{file_id}/content
```

So the app can store each file ID beside its tournament record and fetch the image on request. The same rule means that unwanted files don't clear themselves after 30 days; they remain until the developer deletes them.